**One of my custom tools is really slow. Must I wait for it before replying to Claude?**

*I've always understood that you can't answer a `tool_use` block until you have the final output.*

The Claude API has async tool calls for this case. A `tool_result` block accepts an optional `status` field, which lets you answer the call to a slow custom tool while the tool is still running. You then deliver the real output in a later `tool_result` block for the same call. The first block still has to come immediately after the assistant's tool use message, while the later ones go in later messages. Adding `status` is only part of the setup: async calls place further requirements on both the request and your loop.